**Q: I found a contact signals file inside the Common Room plugin for Claude. What does it cover?**

That file is the Contact Signals Interpretation Guide, a reference for the contact-research skill in the partner-built Common Room plugin. It lives in Anthropic's knowledge-work-plugins GitHub repository at `partner-built/common-room/skills/contact-research/references/contact-signals-guide.md`. The guide sorts contact signals into three types: activity signals (such as email replies and product logins), relationship signals (such as a stretch of inactivity), and job/professional signals (such as a promotion). Each signal is paired with an interpretation. Two further parts cover Spark persona classification, which assigns contacts one of five roles, and conversation starters for outreach.